**I'd like one helper that adds the same content-hash guard to every memory write: create, update, delete. Same parameter everywhere, right?**

No, the three Claude Managed Agents memory operations differ, so your helper needs a branch for each:

| Operation | Content-hash parameter |
| --- | --- |
| CreateMemory | Accepts no `precondition` |
| UpdateMemory | Optional `precondition`: `{"type": "content_sha256", "content_sha256": ...}` |
| DeleteMemory | Optional `expected_content_sha256` |

UpdateMemory is the only one that accepts the `precondition` object, and a mismatch there returns `409` with `memory_precondition_failed_error`. DeleteMemory names its hash parameter differently. CreateMemory has a different safeguard: when the `path` is already occupied, it returns `409` with `memory_path_conflict_error`. All three are beta endpoints for memories, the text documents in a memory store, under `anthropic-beta: agent-memory-2026-07-22`.